**Q: I keep seeing the "SDK WG" mentioned in Model Context Protocol discussions. What is it actually for?**

The MCP SDK Working Group is a working group of the Model Context Protocol (MCP) project. Its mission is to keep the official MCP SDKs consistent with one another, conformant, and current with the specification.

It does this in three ways. It coordinates the implementation of new protocol versions across programming languages. It governs the SDK Tiering System, under which each official SDK has a published tier. And it establishes shared design patterns where they make sense. The intended result is that a developer gets a coherent experience across the official SDKs, while each SDK remains idiomatic to its own language.